Marta leads customer success at a software company, and she spends much of her day switching between her chat with Claude and the system where her company records what customers ask for and which products those requests concern. She wonders whether Claude could work with those records directly.

Her company keeps them in DevRev, and the Claude marketplace on claude.com lists a DevRev plugin for this purpose. Its listing describes it in one line: "Search and update your company's knowledge graph." The plugin lets Claude interact with a user's DevRev workspace, both to search the enterprise knowledge graph and to manage customer-product relationships. Access runs in two directions, since Claude can look information up and can also change it. Marta finds the DevRev page at claude.com/marketplace/plugins/devrev, where the listing offers an "Add to Claude" button.